A podcast studio's transcript-editing agent is being retired, and the engineer in charge needs to know what the removal destroys. The agent runs on self-hosted Claude Managed Agents, installed on Kubernetes from two Helm charts. The servers run in the `cma-server` namespace, and the dispatcher and sandbox pods run in `cma`.

The uninstall deletes both namespaces along with everything they hold. That covers the Secrets, the `/workspace` volumes that hold the sessions' files, and any database that runs inside either namespace. The final command shows the scope:

```bash
kubectl delete namespace cma cma-server
```

The studio's PostgreSQL database runs outside those two namespaces, so the uninstall leaves it untouched. If someone had placed a database inside `cma` or `cma-server`, it would be deleted with the rest. The edited transcripts in `/workspace` will go, so the engineer copies them out before starting.